A complex data problem is handled by splitting it into sub-questions and answering them one by one. Beyond that, the analytical work consists of computing metrics, aggregations and comparisons; spotting patterns, trends, outliers and anomalies; and setting time periods, segments and categories against one another. Anthropic's Data Analyst plugin gives Claude these instructions in the "Analyze" step of its `/analyze` skill, after the data has been gathered.